**What directory does the agent start in?**

*I assumed a Claude Managed Agents agent starts next to my attached files and can just append rows to them. Right?*

Neither part holds. The agent's working directory defaults to `/workspace`, while files attached as session resources sit under `/mnt/session/uploads/`. Those files are also mounted read-only, so appending to one or editing it in place isn't possible. The agent writes a modified version to a new path instead.

Phrase the task accordingly, for example: "Read `/mnt/session/uploads/data.csv`, add the new rows, and save the result as a new file." If you want to download the result from a cloud environment, ask for it in `/mnt/session/outputs/`, the directory that the Files API captures.